**Prove your domain** is a step in the Claude Console that confirms you control the domain of a Sign in with Claude app (beta). It may appear while you publish the app. The step supplies a TXT record, which you add wherever you manage the domain's DNS. Click **Check** afterward, and once the domain reads **Proven**, click **Continue**. The same step is in the checklist on the app's page, where you can get the record ahead of time. That matters because a DNS change may need up to 48 hours to take effect.